The "batch_key not found" error, as described in the scvi-tools data preparation reference of Anthropic's Bio-Research plugin, comes from a wrong column name. The `batch_key` argument of `setup_anndata()` names a column in `adata.obs`, the cell metadata DataFrame of the AnnData object. The reference's fix is to check `adata.obs.columns` to see which names exist.

```python
print(adata.obs.columns)

scvi.model.SCVI.setup_anndata(
    adata,
    layer="counts",
    batch_key="batch"  # Column in adata.obs
)
```